**Q: What JPEG settings should I use for magnified chart crops going to Claude? I'm worried about thin colored lines getting mushy.**

The Claude Cookbook's Python zoom tool, which crops and magnifies image regions at Claude's request, saves its JPEG crops through Pillow with `quality=92` and `subsampling=0`:

```python
buffer = BytesIO()
image.save(
    buffer, format=format, **({"quality": 92, "subsampling": 0} if format == "JPEG" else {})
)
```

For your lines, the setting that matters is `subsampling=0`, which keeps full chroma (color) resolution. With 4:2:0 subsampling, color detail is halved, and that can smear colored chart lines only 1-2 px wide in a magnified crop. The two options are passed only when the format is JPEG, so PNG output from the same `pil_to_base64()` helper is saved without them.